Google Cloud WIF, the Workload Identity Federation path from Google Cloud to the Claude API, consists of three stages:

1. Register the Google issuer, `https://accounts.google.com`, with Anthropic.
2. Bind a Google service account to an Anthropic service account.
3. Have the workload exchange its Google identity token for a short-lived Claude API access token.

The first two stages are configuration. The third is carried out by the running workload, using a token signed by Google for its attached service account.